Compaction in the background changes how the on-demand compaction loop runs on the Claude API (beta). In its basic form, that loop summarizes the entire conversation while the application waits. In the background form, the summary request runs as work continues, and the application swaps the returned block in on arrival. It can be combined with keeping recent turns, which leaves the last few turns word for word.